Reading rate limits through the Anthropic Terraform provider is listed for Claude Models on Google Cloud (Anthropic managed), but not for Claude Platform on AWS. The data sources involved are `anthropic_rate_limits` and `anthropic_workspace_rate_limits`. Workspaces, external keys, telemetry destinations, compliance settings, and models are covered on both platforms, by `anthropic_workspace` and `anthropic_beta_workspace`, `anthropic_external_key`, `anthropic_telemetry_destination` and `anthropic_beta_telemetry_destination`, `anthropic_compliance_settings`, and the data source `anthropic_models`. A name containing `beta_` marks a type backed by a beta API.